**`claude plugin disable --all`**

`claude plugin disable --all` stopped touching built-in plugins that are on by default in Claude Code 2.1.353, released December 18, 2026. An earlier run of the command could have turned one of them off. In that case, this command enables it again, with the plugin's name in place of `<name>`:

```
claude plugin enable cc-plugin-<name>@builtin
```